**Q: This "create something, get an ID, pass the ID around" idea for MCP sounds nice in theory, but I'm skeptical. Do any real project or docs tools work this way?**

Yes. SEP-2567, the Model Context Protocol proposal created 2026-03-11, describes the pattern as already the norm in widely deployed remote MCP servers that manage durable resources, and it cites official ones:

- **Linear:** `create_issue` returns an issue id, which `get_issue`, `update_issue` and `create_comment` take.
- **Notion:** `notion-create-pages` returns a page id, which `notion-update-page` and `notion-move-pages` take.

In both servers, a create tool returns an ID and other tools accept that ID. The proposal calls such an identifier an explicit state handle and recommends the same design in place of session-scoped state.